`injection_location` is an optional field on a Claude Managed Agents `environment_variable` vault credential. It sits inside `auth` as a sibling of `networking` and has the shape `{header: bool, body: bool}`. The sandbox holds only an opaque placeholder for such a secret, and this field controls where in the outbound request the real value is substituted for that placeholder.

```json
"auth": {
  "type": "environment_variable",
  "secret_name": "NOTION_API_KEY",
  "secret_value": "ntn_your-secret-here",
  "networking": { "type": "limited", "allowed_hosts": ["api.notion.com"] },
  "injection_location": { "header": true, "body": false }
}
```